# Voice and Person in a Claude Code Plugin Skill

A skill is a package of instructions built around a `SKILL.md` file, which has YAML frontmatter (a `name` and a `description`) followed by a Markdown body. The skill-development skill, part of Anthropic's plugin-dev toolkit for Claude Code, sets a different grammatical voice for each part and rules out second person in both.

The body is written as commands. A sentence such as "You should start by reading the configuration file." becomes "Start by reading the configuration file." Dropping "you" is only part of the rule, because the guidance asks for objective, instructional language that states the action and leaves out the actor. "Parse the frontmatter using sed." passes. Three alternatives fail, each for naming who acts: "You can parse the frontmatter...", "Claude should extract fields..." and "The user might validate values...".

The description is written in third person, in the pattern "This skill should be used when...". The skill's validation checklist adds three further requirements: specific trigger phrases that users would actually say, concrete scenarios along the lines of "create X" or "configure Y", and wording that is neither vague nor generic.

A pair of hook-related descriptions shows the difference. The skill rejects this one as vague, lacking specific trigger phrases and not in third person:

```yaml
description: Provides guidance for working with hooks.
```

It accepts this one for its third person, specific phrases and concrete scenarios:

```yaml
description: This skill should be used when the user asks to "create a hook", "add a PreToolUse hook", "validate tool use", or mentions hook events. Provides comprehensive hooks API guidance.
```